Translators at Mei's agency review what Claude does to their files. She wants the review screen to show which lines were read, whether a write touched an existing file, and where a replacement landed.

The Claude Messages API supplies these details in the `content` of a `text_editor_code_execution_tool_result` block. A `text_editor_code_execution_view_result` has `content`, a `file_type` of `"text"`, `"image"` or `"pdf"`, and nullable `num_lines`, `start_line` and `total_lines`. A `text_editor_code_execution_create_result` has the boolean `is_file_update`. A `text_editor_code_execution_str_replace_result` has `lines`, `new_lines`, `new_start`, `old_lines` and `old_start`, all nullable, so the screen must tolerate nulls.

A Python sketch over the parsed block:

```python
r = block["content"]
if r["type"] == "text_editor_code_execution_view_result":
    print(r["file_type"], r["start_line"], r["num_lines"], r["total_lines"])
elif r["type"] == "text_editor_code_execution_create_result":
    print("is_file_update:", r["is_file_update"])
elif r["type"] == "text_editor_code_execution_str_replace_result":
    print(r["old_start"], r["old_lines"], r["new_start"], r["new_lines"])
```